`["direct"]` is the sole `allowed_callers` value that the Claude API accepts on `computer_toolset_20260801` and `browser_toolset_20260801`, the client toolsets for computer use and browser use. The property is optional on these entries:

```json
{
  "type": "computer_toolset_20260801",
  "allowed_callers": ["direct"]
}
```

A code execution caller such as `"code_execution_20260120"` can't be listed, so programmatic tool calling isn't supported for these toolsets. `strict: true` and `input_examples` are unsupported on them as well, and the API rejects each of these with an `invalid_request_error`.